Reviewing a metrics write-up from Claude Cowork is easier to start when the weak spots are marked, and the prompt line "flag anything you're not confident about" gets Claude to mark them. Getting the draft to follow a preferred structure and voice takes a different step: place a sample you like in the working folder that Claude is pointed at, so that it has an example to match.